A tech lead keeps her team's how-to procedures next to the code, and she wants an agent to pick them up from the repository instead of having them listed in the agent's own definition.

The Claude Managed Agents notebook `CMA_use_skills_from_a_repo.ipynb`, in anthropics/claude-cookbooks, shows this. Skills are discovered at session start from the `.claude/skills/` directory at the root of a mounted repository, with no `skills` field on the agent.

The notebook covers the layout the scanner expects and the read-then-follow protocol. It also sets out the lifecycle rules that she should know before arranging her files: a skill cap, a single scan, and lazy nested discovery.

Running it needs `GITHUB_TOKEN` set as well as `ANTHROPIC_API_KEY`, and a fine-grained personal access token with public-repo read is enough.